# Two causes of `model_request_failed_error`, compared

In Claude Managed Agents (beta, header `managed-agents-2026-04-01`), a failed model request is reported on the session's stream as an event with the error type `model_request_failed_error`. Many kinds of failed model request share the type. Sessions with async tools add two causes worth checking, and they differ in whether the session can carry on.

| | Async tools refused | Inference geography not allowed |
| --- | --- | --- |
| What happened | The Messages API refuses async tools for the thread's model or for the organization. | The workspace doesn't allow the session's inference geography. |
| First step | Interrupt the agent, which ends its open scripts. | Allow the geography again. |
| Second step | Create a new session. | Send a message to the same session. |

**After a refusal,** the replacement session can take two forms. It can go without async tools, or, when the model was the reason, it can keep them and use a supported model. A refusal aimed at the organization leaves only the first form.

**After a geography failure,** the text of the error is little help, because the message doesn't name the geography. The developer has to look at what the workspace allows. Other requests offer a hint: while the geography is disallowed, the API rejects a `user.message` event with status 400, and an answer to a call might be rejected in the same way. This explains the order of the steps, since a message sent before the geography is allowed again won't be accepted.

Interrupting works in both columns. It is the prescribed opening move after a refusal, and it stays available while the geography is disallowed.